**`agent.mcp_tool_use` can pause just like `agent.tool_use` (Ruby SDK)**

`agent.mcp_tool_use` is the Claude Managed Agents (beta) event for a call to an MCP tool, and it can be held for approval in the same way as `agent.tool_use`. On either event, `evaluated_permission` equal to `:ask` marks the hold. Two permission policies lead there: `always_ask`, and `auto` in a case where it made no determination. A Ruby client covers both events with one test.

```ruby
in :"agent.tool_use" | :"agent.mcp_tool_use"
  if event.evaluated_permission == :ask
    puts "Paused for a decision: #{event.name}"
  end
```